Two jobs run at an escape-room company, both on Claude Opus 4.6. One brainstorms puzzle ideas for staff with a custom `temperature`, and nobody cares how those drafts are marked. The other writes story text for the booking site, which the owner wants identifiable as AI-generated. A teammate proposes banning every sampling parameter across the codebase.

The ban is broader than Anthropic's instruction, which is conditional: omit `temperature`, `top_p`, and `top_k` if the output needs to carry Anthropic's text watermark. It applies to Claude Opus 4.6, Claude Sonnet 4.6, Claude Opus 4.5, Claude Sonnet 4.5, Claude Haiku 4.5, and Claude Opus 3 (model access on request). The booking-site job meets the condition, so its requests leave out all three. The brainstorming job does not, so this instruction doesn't require changing it, with the understanding that its output might not carry the watermark.